A patent owner who wants to know whether other companies' products may be using its patents can turn to a dedicated skill in the Patsnap IP Plugin. The skill locates relevant patents and explains the key features of their claims, then researches competing products and maps the resulting evidence into a comparison. Within the plugin, which Patsnap makes for the Claude marketplace, this skill is called ip-eou-investigation.